A market-intelligence product launches web-research agents on Claude Managed Agents. Its developer wrote a script that adds up token counts and tries to stop costly runs, but the script misses searches and running time.

A session budget replaces that script. It is a hard dollar cap on one session's list cost, and the platform itself meters that cost for tokens, web searches, and session running time. Enforcement happens on the platform, so the stop does not depend on the developer's own tally. The budget works on any model with a list price. Its amount is given in cents, so "500" means $5. If the product starts sessions through a Claude Managed Agents deployment, that deployment applies the same budget to each session it starts. A session that reaches the cap, or goes a fraction past it, pauses with `stop_reason: budget_reached`.